An operations analyst is tired of tools that ask where the plant's exports live every time she runs a report. She wants to answer once and be done.

In the Claude for Manufacturing plugin, that information has a single owner. The `onboarding` skill, which starts when a user says "set us up", owns the export folder path, the file inventory and the refresh cadence, meaning how often the exports renew. It writes the `## Plant context` block. The data-consolidate skill, which joins exports and connector data into one dataset, reads those three things from that block instead of asking.

If the analyst has no plant profile yet, data-consolidate asks her for the folder path once and carries that answer through the rest of the run. It also offers to run `onboarding`, so that the next run does not ask again.